Amara moves a TypeScript app from the direct Claude API to Google Cloud. Her server still exports `ANTHROPIC_API_KEY`, yet the new code fails to authenticate, and she assumes the key has expired.

The key is simply not read. Her app now uses the `AnthropicGoogleCloud` client from `@anthropic-ai/google-cloud-sdk`, the SDK for Claude Models on Google Cloud (Anthropic managed), and that client never uses the base Anthropic SDK's credential sources. `ANTHROPIC_API_KEY`, `ANTHROPIC_AUTH_TOKEN` and profile config files are all ignored. The only `Authorization` header it sends carries the Google bearer token.

The fix is to give the client Google credentials. Amara can set up Application Default Credentials, pass a `googleAuth` or `authClient` from google-auth-library, or supply a `bearerTokenProvider`. On her laptop, one way to set up Application Default Credentials is:

```bash
gcloud auth application-default login
```